Quotes from a 3D-printing shop come from a chatbot on Claude Haiku 5.5, and its developer cannot see why earlier reasoning keeps disappearing, since no code edits past turns on purpose. The history does pass through Python dataclasses between requests. There `0.20` comes back as `0.2`, double spaces inside a message collapse, and a single text block turns into a plain string.

These changes matter under preserved thinking, the Claude API check that binds each `thinking` block to the conversation that produced it. A round trip through ORM objects, dataclasses or a "normalize" pass is where four things drift: interior whitespace, number formatting, key coercion, and string-versus-block content shapes. The check tolerates only a specific listed set of differences, so such drift can invalidate the reasoning that follows it. The shop avoids this by persisting `messages` as sent and assistant content as received, then echoing both.